**Q: I'm writing an enum for the code execution allowlist template changes in the Claude Compliance API feed. What values can show up?**

The update type is `code_execution_domain_allowlist_template_changed`. It appears in the `updates` array of a `ClaudeOrganizationSettingsUpdated` activity from `GET /v1/compliance/activities` and records a change to the organization's code execution domain allowlist template. Both `current_value` (the value immediately after the change) and `previous_value` (the value immediately before it) take one of four strings, `"custom"`, `"full_egress"`, `"package_managers"` or `"unspecified"`, and either field can also be null or absent.

```json
{
  "type": "code_execution_domain_allowlist_template_changed",
  "current_value": "package_managers",
  "previous_value": "full_egress"
}
```

Changes to the allowlist's actual entries use a separate type, `code_execution_domain_allowlist_changed`, whose values are arrays of strings or null.